**`/permissions` rule check in Claude Code 2.1.332**

`/permissions`, the Claude Code command where permission rules are entered, was improved in version 2.1.332 to refuse any rule that would be skipped at the next start. It also shows the reason for the refusal. The changelog's example of such a rule is `rm -rf` written with no tool name.